**My database stores boxes as fractions of image size. Can Claude return those?**

*Normalized values feel cleaner, so I planned to have Claude output them directly.*

Keep the normalization out of the prompt. Claude performs best with absolute pixel coordinates and does not work well when asked for normalized ones, such as values between `0` and `1000`. Spell out the format, for instance: "Return the bounding box of each table as `[x1, y1, x2, y2]` (top-left and bottom-right corners) in pixel coordinates."

Then convert in your own code. Divide by the size Claude resized the image to, not by the padded size. In Python:

```python
def normalize(box, resized_w, resized_h):
    x1, y1, x2, y2 = box
    return [x1 / resized_w, y1 / resized_h, x2 / resized_w, y2 / resized_h]
```